**"Use the functions below," says a chess coach's prompt**

The system prompt of a chess coaching app ends with "use the functions below to check openings." The developer is unsure whether anything sits below that line once the request reaches Claude.

When a Claude API call includes the `tools` parameter, the API constructs a special system prompt from the tool definitions, the tool configuration and any user-specified system prompt. Its purpose is to instruct the model to use the tools and to supply the context they need. That prompt ends in this order:

```text
Here are the functions available in JSONSchema format:
{{ TOOL DEFINITIONS IN JSON SCHEMA }}
{{ USER SYSTEM PROMPT }}
{{ TOOL CONFIGURATION }}
```

The coach's text fills the `{{ USER SYSTEM PROMPT }}` slot, after the JSON Schema definitions and before the tool configuration. The functions are above it, so "below" points the wrong way and can be replaced by the tool's name.